**Which streams can a launch script touch?**

Ngozi, a platform engineer at an insurance software vendor, wants her launch script to write debug notes. Out of habit she opens a log file on descriptor 3 and points the process's input at `/dev/null`.

Both habits break things in a Claude Code self-hosted environment (public beta, Team and Enterprise plans), where the runner starts her wrapper script and Claude Code runs as the child. The child's stdin serves as the runner's control channel, delivering token rotations and session-end signals. File descriptor 3 is a pipe the runner opens to read the child's activity signals, which drive the idle and startup timeouts, so the wrapper must neither close nor reuse it.

Ending with a plain `exec` into the runner's own binary keeps both intact:

```bash
exec "$CLAUDE_RUNNER_CLAUDE_BIN" "$@"
```

Ngozi is free to redirect the child's stdout. Descriptor 3 and stderr should stay attached to the runner.